**Code review: a Python eval runner for a Claude summarizer**

This excerpt comes from a team's own Python runner for a Claude-powered summarization app. The helper and variable names are the team's, not SDK names.

```python
quality = grade(output, case["expected"])  # expected = the correct summary
row["score"] = quality - 0.01 * latency_s
print(f"{pct_faster}% faster than baseline")
```

**Line 1.** The comment assumes that `expected` always holds ground truth. Most eval cases carry the field, yet its meaning depends on how grading is done. Summaries have many valid phrasings, so this app will use a judge model. Settle the grading method, then define the field to suit it.

**Line 2.** Subtracting latency from quality merges two measurements, so a low score could mean a poor summary or a slow one. Latency, cost and output tokens are side-channel metrics. Record the chosen ones for every case, whichever method grades quality, and store each in a column of its own next to the quality score.

**Line 3.** A percentage with no base leaves the reader unsure whether a turn takes 2 s or 20 s. The absolute value is what production will feel, so print it first and let the relative change follow.

A revision of the last two lines:

```python
row.update(score=quality, latency_s=latency_s, cost=cost, output_tokens=output_tokens)
print(f"{mean_s:.1f} s/turn, ${mean_cost:.3f}/call, {mean_tokens} output tokens")
print(f"{pct_faster}% faster than baseline")
```

The output then reads like "19.8 s/turn, $0.031/call, 480 output tokens," followed by "33% faster than baseline."